The board-minutes skill in Anthropic's corporate-legal plugin instructs Claude to flag every part of the draft minutes whose content is a placeholder and needs the attorney's input before the minutes are accurate. A placeholder is stand-in text used where information is missing. For example, when no meeting materials were provided, the skill has Claude insert `[PLACEHOLDER — summarize discussion here]` and not fabricate discussion content.